**Q: We have a mix of old and new servers at work, and one of them is still on Node 16. Before I add the Claude Agent SDK to a project there, what version of Node does the TypeScript package call for?**

The TypeScript Claude Agent SDK, published on npm as `@anthropic-ai/claude-agent-sdk`, lists Node.js 18+ as its Node.js version. That means version 18 or any later release. Your Node 16 server falls below that range, so move it to Node.js 18 or newer, or use one of your machines that already qualifies. Once the runtime is at 18 or above, add the SDK to the project:

```sh
npm install @anthropic-ai/claude-agent-sdk
```